**An error in `navigate` doesn't cancel the desktop work**

Say a `navigate` call fails partway through a turn that also holds a desktop `screenshot` call and another browser call. The later browser call is skipped, while the `screenshot` call isn't, because it belongs to the other toolset. Swap the roles and the outcome is symmetrical: a failing `computer` call leaves the turn's `browser` calls in place. This per-toolset, per-turn skipping is the behavior of the tool runner, the agentic loop helper in Claude's Python and TypeScript SDKs, for the beta browser and computer toolsets.